**`/claude-api` skill updates in Claude Code 2.1.309**

The `/claude-api` skill received several updates in Claude Code 2.1.309. When asked to add OpenTelemetry, it offers API tracing alongside SDK tracing. It checks the live docs before saying a feature is unsupported. It was also updated to reflect that service account keys and Workload Identity Federation tokens can now manage OpenTelemetry destinations.